**Worked example: one quote line through Gate 3, turn by turn**

This illustrative sequence follows the rules of the `rfq-to-quote` skill in the Claude for Manufacturing plugin. The line has a customer drawing and no routing, so step 7 builds an internal estimating model from the drawing.

**Turn 1.** The estimator writes, "build it and go straight to the price." No model is on screen yet.

**Turn 2.** Step 7 produces a geometry estimate in `draft`. The skill directs Claude to halt at Gate 3, the estimator's review point, and say so: *"Paused at Gate 3, step 8. The model for line 1 is built and drafted below. Confirm or correct it; hours are derived from what you confirm."* The request from turn 1 does not carry the line past the gate. It was made before the model was visible, so it counts as generic continuation, and the turn that shows a model never confirms it as well.

Among the items displayed is the read-back, the value taken from the finished model, beside the hand calculation: *"volume 1.6858 in³ (model) against 1.6858 in³ (hand calc from the drawing)"*. Both figures must be printed even when they agree, and "matches" on its own is not allowed.

**Turn 3.** The estimator reviews the tolerances and corrects one reading. The correction is written to `approval.note`, and the estimate is re-emitted as `confirmed` with the person who confirmed it and the time.

**Turn 4.** Hours are derived from the confirmed estimate. The confirmation did not approve any of them, because hours come after the gate.

**Later.** The customer sends a new drawing revision. The earlier yes covered only the model, tolerances, datums and operation list that were shown, so it does not extend to that revision.